**Q: Where do failed or skipped design variants end up in the final ranking from `trade-study-report`? Last place?**

They get no place in the ranking at all. The variant manifest contract in the claude-for-manufacturing plugin sets the behavior for any row whose `status` is `regeneration_failed` or `skipped`. The `trade-study-report` skill lists the row as an unevaluated option, excludes it from the ranking, and says that it was excluded. The manifest, which `design-space-explore` emits with one row per variant, requires a `status_detail` on such rows to record why the variant failed or was skipped.